**Q: What performance and allocation numbers does the Portfolio Review show in the Claude for Financial Advisors sample prep doc?**

In the fictional Miller sample of a `/pre-meeting` document, the Portfolio Review reports quarter-to-date (QTD) and year-to-date (YTD) performance, net of fees as the portfolio platform reports it, against a blended benchmark. The illustrative figures are +3.8% QTD and +9.2% YTD, versus +4.1% and +9.6% for the 60/35/5 benchmark. A drift table then compares target and actual weights by asset class, with equities at 65% against a 60% target. A line on cash and flows gives $110K in cash and no large flows. A current-positioning summary describes the equity sleeve as roughly 80/20 domestic to international against the model's 70/30.